Following a rebrand, a museum audio-guide writer needs one more sign-in callback, on a domain unrelated to its homepage. The developer wants to know whether that's permitted after launch and which DNS records to line up.

The product is a live Linked billing app, part of Claude Platform OAuth (beta), billing Claude API requests to customers' linked organizations. On a live app, the Claude Console asks for domain proof only when the homepage or a redirect URI has changed, so a name or logo edit never prompts for it. His edit does. After he clicks **Save changes**, the Console examines all the app's domains, edited or not, and names each one that no proven domain of his organization covers.

The separate domain is allowed, provided his organization proves it. The change also goes to review, which limits new connections to test users until approval. With invoiced billing, no domain check or review occurs.